The federal civil notice of appeal has its own row in the federal plausibility bands of Anthropic's legal-clinic plugin, which are rough ranges for flagging unlikely due dates. The typical range is about 30 days after judgment entry, citing FRAP 4(a)(1)(A). The row adds that the period is 60 days if the US is a party, citing FRAP 4(a)(1)(B). These citations are model knowledge to verify unless a supervisor has replaced them.